**Hooks, `env` and `apiKeyHelper` before trust in Claude Code**

Hooks in a repository's settings files, its `env` block, helper commands such as `apiKeyHelper`, and a project skill's hooks and `allowed-tools` are all used by Claude Code before that exact folder is trusted. Trust here means accepting Claude Code's workspace trust dialog for the folder. These items take effect when you trusted only a parent folder and started an interactive terminal session in a subfolder outside git. They also take effect in a `claude -p` or SDK session in a folder that was never trusted.